Writing every line of code oneself is the typical, slow lot of a PhD student. At Australia's Garvan Institute of Medical Research, students using Claude were instead directing a team of AI agents, and were said to gain productivity, room for high-level thinking, deeper engagement with the science and a new ability to come up with hypotheses. The person making this claim was Garvan's Chief Scientific Officer, Sarah Kummerfeld, whose phrase in Anthropic's customer Q&A was that the students were "essentially becoming managers."